`magic_link_login_succeeded` (a sign-in by email link), `social_login_succeeded` (a social login), `user_logged_out` (a sign-out), and `account_deleted` (an account deletion) are among the account-level types in the Compliance API Activity Feed. Account-level means that the activity belongs to the member's account instead of one organization. The feed records these four types only for members whose email address is on a domain that the parent organization has verified. The list leaves out SSO sign-in activities, the `sso_login_*` types.